# Two questions to answer before running a model-upgrade script

A short Python script is enough to move an agent in Claude Managed Agents (beta) to `claude-opus-5-6`. In the code below, `agent` is the agent as just retrieved, which supplies the `id` and the current `version` that the call takes.

```python
updated_agent = client.beta.agents.update(
    agent.id,
    version=agent.version,
    model={
        "id": "claude-opus-5-6",
        "effort": "medium",
        "inference_geo": "us",
    },
)

print(updated_agent.model)
```

`effort` sets the model's effort level and `inference_geo` pins where inference runs. Adjust or drop them to match your choices. The final line prints the resulting model configuration. A correct printout still leaves two matters open.

**Does Terraform manage this agent?** If the agent is defined through the Terraform provider, the script's change won't last. The next `terraform apply` changes the model back to what the resource says. For such an agent, write the `model` object into the agent's resource.

**Does any code read what the advisor says?** An advisor is a second model that the agent consults. Whether your client can read its advice depends on the advisor's model: some deliver the full advice to the agent and only a placeholder to the client. The two models must form a valid pair, and a new agent model might pair only with an advisor of the placeholder kind. A logger, a user interface or an evaluation job that consumes the advice text could therefore lose its input after the migration. Check how consultations work before changing either model.

If the answer to both questions is no and the agent isn't managed with `ant apply` either, the SDK call is a suitable place for the change. Parts of this don't apply as written on Amazon Bedrock.